**The closing checklist of the competitive-analysis skill**

Anthropic's financial-services GitHub repository includes a Market Researcher agent plugin, and one of that plugin's skills is `competitive-analysis`, a framework for building competitive landscape decks. A skill here is a set of written instructions that Claude follows for a type of task. This one closes with a quality checklist that Claude is to work through before it finishes a deck. The checklist is divided into four categories: prompt fidelity, data consistency, layout and content.

Prompt fidelity asks whether the deck is the one the user requested. Claude is told to confirm that slide titles match what the user specified, verbatim. Where the user said chart there should be a chart, and where they said table there should be a table. Every competitor, year and data point the user listed has to be present, and values and formats have to be exactly as specified.

Layout concerns the physical arrangement of each slide. Three conditions apply: titles fit without overflow, no elements overlap, and all text sits within its containers with no clipping.

After the four lists comes one more instruction, which is to run standard visual verification checks on every slide. The skill gives its reason: this step "catches overlaps, overflow, and low-contrast text that don't show up when you're reading back the XML." Two of those three faults, overlaps and overflow, are also named in the layout category. Low-contrast text appears only in the visual verification instruction.